Admin permissions on Claude Enterprise custom roles give members access to administrative areas such as billing, identity, or privacy without making them Owners. They can't be used to grant or revoke the built-in Owner, Admin, or Primary Owner roles. Managing Owners and Admins stays with Owners and Primary Owners, even when a member holds admin permissions, and only Owners can manage other Owners.